**Q: I share one error mapper between the link-status call and the unlink call. A forgotten beta header is a 400 on both, correct?**

Only on the status check. In Linked billing (Claude Platform OAuth, a Beta Service), `POST /v1/user_profiles/{id}/unlink` answers a missing beta header with `404`, while `GET /v1/user_profiles/{id}` answers it with `400`. On unlink, `404` also covers a user profile that doesn't exist, and `400` means that `oauth_app_id` is missing or isn't in the form of a client ID.

A well-formed unlink, with your operator service account's access token in `ANTHROPIC_AUTH_TOKEN`, looks like this:

```bash
curl https://api.anthropic.com/v1/user_profiles/uprof_01HV9Z/unlink \
  -H "authorization: Bearer $ANTHROPIC_AUTH_TOKEN" \
  -H "anthropic-version: 2026-10-21" \
  -H "anthropic-beta: user-profiles-search-2026-08-30" \
  -H "content-type: application/json" \
  -d '{"oauth_app_id": "clid_01ABcDeFgHiJkLmNoPqRsTuV"}'
```

Have the mapper report an unlink `404` as "profile missing or beta header missing."